**A denied custom tool call gets no run and no result (Claude Managed Agents)**

Receiving a request from a Claude Managed Agents session is not enough reason to execute it. Some custom tool calls are denied, and for those your application stays silent: the tool isn't run and no `user.custom_tool_result` goes back. Others need your decision first, which you give in a `user.tool_confirmation` before any execution. The rest can run straight away. The field that separates these cases is `evaluated_permission` on the `agent.custom_tool_use` event, where `allow` means run and `ask` means confirm first.